A user of Anthropic's Ralph Loop plugin may need to end a loop that is still running in Claude Code. During such a loop, a Stop hook blocks Claude's attempts to exit and returns the same prompt, and the number of iterations is unlimited by default. The command that cancels the active loop is `/cancel-ralph`, entered like this:

```bash
/cancel-ralph
```